**Can I leave `max_iterations` out of a `user.define_outcome` event? And could I set it to 50 for a tricky deliverable?**

Leaving it out is fine; 50 is too high. In Claude Managed Agents, `user.define_outcome` starts a session on a deliverable that the harness grades against your rubric, iteration by iteration, while the agent revises. The `max_iterations` field on that event is optional. Its default is 3, and its maximum is 20. This Python SDK call asks for the ceiling:

```python
client.beta.sessions.events.send(
    session_id=session.id,
    events=[
        {
            "type": "user.define_outcome",
            "description": "Write a competitor-pricing report as report.md",
            "rubric": {"type": "text", "content": "- Every claim cites a source URL"},
            "max_iterations": 20,
        }
    ],
)
```

Removing the `max_iterations` line gives you the default of 3.